Notion demonstrates that several skills can be built for one Model Context Protocol (MCP) server. It has separate skills for meeting prep, research, knowledge capture and spec-to-implementation. An MCP server connects Claude to an external platform, and a skill supplies the procedure for using that connection. Anthropic cites Notion's pattern in "Extending Claude's capabilities with skills and MCP servers" (December 19, 2025), noting that a skill can enhance the value obtained from a single MCP connection.